**Our channel resource has no `enabled` line. Does that count as "Claude off" for removal?**

Claude is enabled on the Slack workspace, and the `anthropic_beta_claude_tag_slack_channel` Terraform resource leaves the value out.

No. A channel without its own value inherits one, such as the workspace's, so Claude is on there. The Claude Tag API (beta, for Claude Enterprise organizations only) usually refuses to remove a channel while Claude is on, and it treats inherited "on" the same as "on" set directly in the channel. Add `enabled = false` to `settings` in the first apply, alongside `deletion_protection = false` outside `settings`.

There is one exception: under a restricted compliance configuration, removal succeeds while Claude is on, so don't change `enabled`. In every case, the removal itself is irreversible.